**A typewritten play, scanned but not searchable**

A community theatre's developer is building a line-rehearsal app. The only copy of an old play is a scanned PDF, and retyping it has stalled at page three.

Anthropic's `ant` CLI can send the scan to Claude Opus 5.6's API model ID, `claude-opus-5-6`, in one command:

```sh
ant messages create --model claude-opus-5-6 --max-tokens 1024 \
  --message '{role: user, content: [
    {type: document, source: {type: base64, media_type: application/pdf, data: "@./scan.pdf"}},
    {type: text, text: "Extract the text from this scanned document."}
  ]}' \
  --transform 'content.#(type=="text").text' -r
```

The `"@./scan.pdf"` reference inlines the file, base64-encoded automatically because it is binary. `--transform` takes a GJSON path that selects the text block by type, since the first block from `claude-opus-5-6` can be thinking. `-r` prints the string unquoted.